A team whose Claude API integration fetches webpages and PDFs may want the same capability through AWS. Web fetch availability matches there: the Messages API and Managed Agents both have the status Available, and each covers all models. The difference between the two APIs still holds, since `max_uses` and `citations` can be set on a Messages API `web_fetch` tool but are not available in Managed Agents. The AWS offering with this matching availability is Claude Platform on AWS.